**Q: I connected with `auto` in the MCP Inspector. How can I tell which era I actually ended up on?**

Look in either of two places once the connection is up. The MCP Inspector shows the negotiated protocol era as a badge on the Messages header of the **Protocol** tab, and it also lists it in **Connection Info**. The era is legacy for MCP before the 2026-07-28 revision and modern for MCP as of that revision.

The check is useful with `auto`, because that setting probes `server/discover` and falls back to `initialize` on any non-modern outcome. The setting alone therefore doesn't tell you which era was negotiated.